A director at a fund that backs young neighborhood groups worries that an automated review would mark every applicant with only a year or two of records as dangerous, which would defeat the fund's purpose. Grant Guardian, the Claude-based financial review tool from the Patrick J. McGovern Foundation, anticipates this concern. Funders can configure its evaluation parameters, the settings by which finances are assessed, to fit their own grant-making philosophy. The foundation's Claude Enterprise case study gives this very example: funders focused on supporting emerging organizations can adjust settings so that newer nonprofits with shorter financial histories aren't automatically flagged as high-risk. The director would therefore set the parameters to reflect the fund's priorities, and Claude would organize each applicant's metrics into a profile matching those criteria.